# Troubleshooting: an MCP server reports "failed" in the Claude Agent SDK

**Symptom.** An agent built with the Claude Agent SDK cannot use an MCP (Model Context Protocol) server that you configured, and you don't know which server broke or why.

**Find the server.** Each query begins with a `system` message whose subtype is `init`, and that message lists every MCP server with its connection status. In TypeScript, loop over `message.mcp_servers`:

```typescript
if (message.type === "system" && message.subtype === "init") {
  for (const server of message.mcp_servers) {
    if (server.status === "failed") {
      console.error(`Server ${server.name} failed to connect`);
    }
  }
}
```

The Python SDK exposes the same list through `message.data.get("mcp_servers", [])` on a `SystemMessage`.

**Rule out a false alarm.** A server marked `"pending"` has not necessarily failed. To see where it stands later in the session, call the query's `mcpServerStatus()` method in TypeScript or `ClaudeSDKClient.get_mcp_status()` in Python.

**Match the cause to the kind of server.**

- *Any server that needs credentials:* confirm that the required tokens and credentials are set. For a stdio server, compare the `env` field with the variables the server expects.
- *Servers launched with `npx`:* confirm that the package exists and that Node.js is in your PATH, because a server that isn't installed cannot start.
- *Database servers:* check the format of the connection string and confirm that the database is accessible.
- *Remote HTTP or SSE servers:* confirm that the URL is reachable and that any firewalls allow the connection.